A nightly job that Connor runs with Claude Code in non-interactive mode has started failing whenever Claude tries to hand off a task. The message reads:

```text
subagent_type is required
```

The day before, he had set `CLAUDE_AGENT_SDK_DISABLE_BUILTIN_AGENTS=1`, which in non-interactive mode and the Agent SDK removes all built-in subagent types.

The error comes from the Agent tool, which Claude uses to start subagents. It appears when two things coincide: the Agent tool call omits `subagent_type`, and the session has no `general-purpose` subagent to fall back on. General-purpose is the built-in agent for complex, multi-step tasks, and Connor's variable removed it along with the other built-ins. To avoid the failure, either the call needs to include `subagent_type`, or the session needs a `general-purpose` subagent available as the fallback.